**Why an idle run ended with `timeout_error`**

A workflow run in the Claude Managed Agents beta can time out while it is doing no work. The clock on a run, the background execution of an agent-written multi-agent program, keeps going during a pause, such as one at the session's budget. It also keeps going while the run waits for your client to respond. A run left paused long enough can therefore end with `timeout_error`. The bound it hit is the run's lifetime limit, which the agent is able to set at the start.